**`icons` on an MCP `Resource`**

`icons` is an optional array of `Icon` objects on the `Resource` type in the Model Context Protocol (MCP) 2026-07-28 schema. It supplies sized icons that a client can display in a user interface. Clients that support rendering icons MUST support at least `image/png` and `image/jpeg` (and `image/jpg`). They SHOULD also support `image/svg+xml`, which is scalable but requires security precautions, and `image/webp`.

```json
"icons": [
  {
    "src": "https://example.com/rust-file-icon.png",
    "mimeType": "image/png",
    "sizes": ["48x48"]
  }
]
```